**I've set `HTTPS_PROXY` for Claude Code. Will its WebSocket connections to my own machine now get routed out through the proxy unless I whitelist localhost?**

They won't. Claude Code never uses the proxy for its WebSocket connections to loopback destinations, which are the addresses that point back at your own computer: `localhost`, `::1`, and anything in `127.0.0.0/8`. For those connections, you don't have to add a loopback entry to `NO_PROXY`, the variable that lists hosts to bypass the proxy. The guarantee is specific to WebSocket connections. Administrators who deploy a proxy address for Claude Desktop local sessions should still keep `localhost`, `127.0.0.1`, `::1`, and `.local` in `NO_PROXY` so that local requests bypass it.